`build-report-lite.mjs` is the lite builder that generates `report.html` for an eval made with `/claude-api build-eval`. It ships with the claude-api skill and is not part of the user's repo. A teammate first runs any `/claude-api` command, which extracts `shared/evals/report/build-report-lite.mjs` along with the skill's guides, and then runs the builder with `node`:

```bash
R="<base directory>/shared/evals/report"
B="$R/build-report.mjs"; [ -f "$B" ] || B="$R/build-report-lite.mjs"
node "$B" .claude/hillclimb/<flow>/
```

`<base directory>` is the "Base directory for this skill" shown when the skill loads. The script falls back to the lite builder when the full `build-report.mjs` is absent.